Counting an agent's web fetches from the usage totals of a Claude Managed Agents (beta) session won't work. Fetch requests are unmetered and carry no per-request charge, which leaves `web_fetch_requests` at `0` however many the agent made. Web searches are treated differently: every search request is priced into the session's list cost and tallied in `web_search_requests`. Both counters sit in `usage.server_tool_use`, whose counts of server-executed tool requests exist for pricing.